**Q: Getting "Failed to join session" from the Zoom Video SDK Linux bot. I suspect my session name has to match something inside the token. True?**

True, and that mismatch is one of four causes listed by the Video SDK Linux session-join example in the partner-built Zoom plugin, from Anthropic's knowledge-work-plugins repository. The JWT token carries the session name in its `tpc` claim, and the name passed to `ZoomVideoSDKBot` has to match it. The four causes are:

1. An invalid JWT token.
2. A session name that doesn't match the JWT `tpc` claim.
3. Wrong SDK credentials.
4. An expired token.

The example's fix is to verify the JWT payload and regenerate the token. Expiry is worth checking, since the example's generators set the token's `exp` to 2 hours after its `iat`.